How does AI affect the curriculum, the pedagogy, and the assessment of a particular discipline? A faculty member asking that question may also want to work with colleagues on applying the 4D AI Fluency Framework to their field. Analyzing that impact and jointly creating discipline-specific applications of the 4Ds are both covered by Teaching AI Fluency, offered on Claude Academy.